**Q: We run Claude Platform on AWS. What steps and IAM permissions let me see when Anthropic staff accessed our content?**

Those records are Access Transparency events, and you read them from the Compliance API Activity Feed. On Claude Platform on AWS:

1. From the AWS Console, sign in to the Claude Console with the Admin role.
2. Open the Compliance page at https://platform.claude.com/data-controls/compliance and switch on the **Compliance API** toggle.
3. Read the feed.

Two IAM actions must be allowed by your policy. `UpdateComplianceSettings` lets you change the toggle, and `ListComplianceActivities` lets you read the feed. If you use the `AnthropicFullAccess` policy, you already have both.